**Q: Our team reaches Claude through Google Cloud, the Anthropic managed option. How do we fetch the events of a Managed Agents thread there?**

Send the beta List Session Thread Events request to `claude.googleapis.com`, with your project and workspace in the URL, and authenticate with an access token from `gcloud`:

```bash
curl https://claude.googleapis.com/v1/projects/$ANTHROPIC_GOOGLE_CLOUD_PROJECT/locations/global/workspaces/$ANTHROPIC_GOOGLE_CLOUD_WORKSPACE_ID/invoke/v1/sessions/$SESSION_ID/threads/$THREAD_ID/events \
    -H 'anthropic-version: 2026-10-21' \
    -H 'anthropic-beta: managed-agents-2026-04-01' \
    -H "Authorization: Bearer $(gcloud auth application-default print-access-token)"
```

The location segment is `global`, and the usual path `/v1/sessions/$SESSION_ID/threads/$THREAD_ID/events` follows `/invoke`. The bearer token is the output of `gcloud auth application-default print-access-token`. The version and beta headers match those used on the Claude API directly.